The "> Render" toggle in the claude-api skill's full eval viewer (`build-report.mjs`) appears automatically on fenced `html`, `svg` and `json` code blocks inside an assistant turn's `content`. The viewer suppresses the toggle on any turn that already has attachments, which makes the structured slot the single source for an artifact. Put each output in `Turn.attachments` once, and do not also screenshot it into a separate file or rely on a fenced block in the response text.